An IT lead at a publishing house wants an agent to read manuscripts kept in cloud storage and then update the company's internal production tracker. He asks how the agent gets at the files, and what holds the login for the tracker.

Claude Managed Agents for Amazon Bedrock, announced by Anthropic in public preview, has a route for each. Agents can use files mounted from the customer's Amazon S3 bucket. They reach MCP tools (tools offered over the Model Context Protocol) and internal systems through AgentCore Gateway.

AgentCore Gateway has two jobs here. It holds the credentials, and it applies the IAM roles, or AWS access roles, that the customer defines. In his case the manuscripts are mounted from the S3 bucket, the tracker is reached through AgentCore Gateway, and his team defines the IAM roles that the gateway applies.